**Browser Use Demo test suite: location and installation**

The Browser Use Demo, a reference implementation for browser automation with Claude using Playwright, lives in Anthropic's claude-quickstarts GitHub repository. Its pytest test suite sits in `browser-use-demo/tests/`. The suite's test dependencies can be installed in either of two ways, from a requirements file or through the package's `test` extras:

```bash
# Install test dependencies
pip install -r test-requirements.txt

# Or install with extras
pip install -e ".[test]"
```